A finance plugin built by one team can become the plugin the whole finance organization runs, version-controlled and able to receive improvements for all users at once. Anthropic gives this example of how Claude Cowork spreads: individual teams experiment, and admins distribute the successes through managed plugin marketplaces. Anthropic says that tribal knowledge is thereby captured for reuse and not lost with a departing employee. Its guide "Deploying Claude across your organization" sums up the pattern as "bottom-up discovery, top-down scale."